When migrating a Claude Messages API request in which a server's tools were disabled, the `false` value moves out of the server definition and into the `tools` array. This applies to the beta MCP connector, which reaches remote Model Context Protocol (MCP) servers. The deprecated `mcp-client-2025-04-04` format wrote the setting as `tool_configuration.enabled: false`. The current format expresses it like this:

```json
{
  "tools": [
    {
      "type": "mcp_toolset",
      "mcp_server_name": "example-mcp",
      "default_config": {"enabled": false}
    }
  ]
}
```

The object shown is an MCPToolset, and the field that now holds the boolean is `default_config.enabled`.